The initial system prompt of a Claude API conversation goes in the top-level `system` parameter, not in the first slot of `messages`. That first slot, `messages[0]`, is off limits to entries with `role: "system"`, even on models like Claude Sonnet 5.5 that accept them later in the array. Those later entries may hold only text. Both limits describe the mid-conversation system message.